**Q: New to the Claude Agent SDK for TypeScript here. How can I tell when the settings I pass are broken and aren't being applied?**

Version 0.3.330 of the SDK gave you two signals, one for each kind of problem.

If you pass `settings` as a JSON string and the string doesn't parse, `query()` fails with an error. That release changed `query()` to behave this way.

If `settings`, or a user, project or local settings file, fails validation and is not in effect, you get a `system/informational` warning tagged `settings_not_in_effect`. That warning was added in the same release.

Handle the `query()` error for JSON strings that don't parse, and watch for the `settings_not_in_effect` tag to catch settings that fail validation.